**Two questions from a one-sentence request**

Only two points needed a question in an example where an owner asks for weekly sales by location versus last year, accounts receivable (AR) aging and labor percent. One was the denominator for labor, settled as revenue rather than total costs. The other was the AR grouping, settled as company-wide. The owner's own sentence supplied the metric, grouping and comparison. This worked example of inferring versus asking is the weekly sample spec in the report-builder skill of Anthropic's Small Business plugin.